**We want to create Managed Agents sessions ahead of time, while the user is still typing. Does that buy anything, or does the sandbox wait for the first message anyway?**

It doesn't wait for a message. In Claude Managed Agents (beta), the environment's sandbox starts provisioning as soon as the session is created, so the first tool call doesn't have to wait on it. That holds even when the create request has no `initial_events`, the optional array that seeds a session with its first events.

Provisioning is separate from the agent's work, though. A session created without `initial_events` is only registered, and the agent begins the task once you send it a user event.